**Two groups, two spend limits: which one counts in Claude Enterprise**

A member can sit in several groups that each have their own per-user monthly spend limit. Provided that member has no individual limit, a Claude Enterprise organization applies either the higher or the lower of the group amounts, and an admin decides which. The choice is a dropdown offering "Higher group limit" and "Lower group limit," found at "Member limit from groups" under Spending defaults. It is known as the Multi-group spend limit setting.